**Building a read-only skills browser for my team. Which routes only fetch data?**

The Claude Skills API has four `GET` endpoints, and they map neatly onto a browser's screens:

- `/v1/skills` is ListSkills, suited to the index page.
- `/v1/skills/{skill_id}` is GetSkill, which returns one skill's details.
- `/v1/skills/{skill_id}/versions` is ListVersions, which lists that skill's versions.
- `/v1/skills/{skill_id}/versions/{version}` is GetVersion, which fetches a single version.

The same paths also accept other methods: the two collection paths take `POST` to create, and the two item paths take `DELETE`. A read-only tool should therefore send `GET` only. Each request needs an `anthropic-version` header and an API key. No beta header applies, because the Skills API is out of beta.